**Q: Now that every `claude-fable-5-2` call has a fallback model configured, can I delete the refusal-handling branch from my code?**

Keep it. The server-side `fallbacks` parameter (beta) makes the Claude API re-run a declined request on the fallback model, but that model can refuse as well. When the final response still carries `stop_reason: "refusal"`, the whole chain refused: the original model and every fallback. Your Python code needs a path for that outcome, and `stop_details` gives structured information about it:

```python
if response.stop_reason == "refusal" and response.stop_details:
    print(f"Category: {response.stop_details.category}")
    print(f"Explanation: {response.stop_details.explanation}")
```

For the same reason, evidence that a fallback ran doesn't prove that you got an answer. Check that `stop_reason` is something other than `"refusal"` before you treat the request as rescued.